A newly qualified primary teacher uses Claude to draft lesson ideas in the evenings. She has no budget for paid materials, and she wants what she prepares to match the national curriculum instead of being generic. She wonders whether there is teaching material she can bring into Claude without paying for it.

The Oak National Academy plugin fits this need. Its listing in the Claude marketplace on claude.com describes it as "Free, national curriculum-aligned Oak teaching resources." Both of her conditions appear in that description: the resources cost nothing, and they are aligned to the national curriculum.

To get it, she opens the plugin's page at https://claude.com/marketplace/plugins/oak-national-academy and selects the "Add to Claude" link, which opens in a new tab.